**Should on-call triage be able to open Transcripts?**

*Our on-call rotation watches Enterprise Frontier Safeguards alerts and hands cases to reviewers. A teammate says they need the Transcripts to prioritize.*

Anthropic recommends otherwise. It suggests splitting access to the Case bucket by prefix, so that people who triage alerts don't see prompts and responses. In this beta feature, the split looks like this:

- `review-cases/` (Safety Case files): triage and reviewers read.
- `review-notices/` (Safety Notices, Anthropic's messages about your cases): triage and reviewers read.
- `transcripts/flagged/` (the prompts and responses): reviewers read.
- `review-responses/` (your response files): reviewers write.

Triage still sees fields such as `policy_categories` and `enforcement_action` in the case file.